Tomás has wrapped his billing specialist in a tool for a gym chain's member assistant. The main agent's prompt still mentions the specialist in several places, and he is unsure how much of it to rewrite.

Step 4 of the skill in Anthropic's single-agent-loop-kit repository says to edit the main agent's prompt and targets, and to keep the edit small. The subagent comes out of the list of agents the main agent can hand off to, and out of every rule that names it. That makes the tool the only way to reach it in the variant being scored.

Tomás adds at most a sentence on when to call the tool, because the description on the tool should do most of that work. This edit is the one part of the change that every task shares, so he lists each line he touched in `change.md`.